Enterprise Frontier Safeguards (EFS) addresses three needs among the customers you serve with Claude. The first is access to models that require 30-day data retention. The second is the ability to choose who holds their safety data. The third is having your team or their own, and not Anthropic's, review what safety monitoring finds. Offering EFS to customers is in beta, and your company needs Anthropic's approval to do it.